# Which event should my listener use?

A listener in the email-agent demo (Anthropic's claude-agent-sdk-demos repository) is a TypeScript script tied to a single event, named in the `event` field of its `config`. The `EventType` union offers six choices.

| `event` value | Fires when |
|---|---|
| `email_received` | a new email arrives |
| `email_sent` | the user sends an email |
| `email_starred` | an email is starred |
| `email_archived` | an email is archived |
| `email_labeled` | a label is added to an email |
| `scheduled_time` | a cron-based time is reached |

**Reacting to what comes in.** Watching for urgent messages from a boss or archiving newsletters automatically depends on incoming mail, so `email_received` fits. Its handler receives the new `Email` and the `ListenerContext`, the object of actions a listener can take. An urgent-mail watcher's handler body looks like this:

```typescript
const subject = email.subject.toLowerCase();
if (!subject.includes("urgent") && !subject.includes("asap")) return;
await context.notify(`Urgent email: ${email.subject}`, { priority: "high" });
```

**Tracking what goes out.** A record of your own messages to clients calls for `email_sent`, whose handler receives the sent `Email` along with the `ListenerContext`:

```typescript
if (!email.to.includes("client")) return;
await context.notify(`Sent to client: ${email.subject}`);
await context.addLabel(email.messageId, "client-sent");
```

**Acting on the clock.** A daily summary has no triggering message, which makes `scheduled_time` the match.

**Following the user's own sorting.** A workflow that starts when someone stars, archives or labels a message uses `email_starred`, `email_archived` or `email_labeled`. Under any of the six events, pattern-triggered workflows and complex conditional logic are written in the handler.